A developer at an online learning company keeps a spreadsheet that guesses, from similar names, which course layouts were copied from which originals. Renamed copies keep breaking it.

The Compliance API records the lineage directly. In the feed at `GET /v1/compliance/activities`, a `design_project_created` activity marks the creation of a Claude Design project, and its optional `source_project_id` identifies the project the new one was created from. The field applies when the project was made via duplicate, remix, or template-from-project. For direct creation it is unset, since there is no earlier project to point to.

An excerpt for a remixed project:

```json
{
  "type": "design_project_created",
  "creation_method": "remix",
  "design_project_id": "design_proj_01HX...",
  "source_project_id": "design_proj_01HX..."
}
```

Linking each `design_project_id` to its `source_project_id` gives him a parent-and-child map built on IDs rather than names.